# Code review: a shared header list for Claude API calls in Bash

A pull request adds a Bash script that calls the Claude API with cURL. The team's API key is scoped to the whole organization. The author defined one header array and planned to reuse it for Messages requests and for Admin API requests.

```bash
HEADERS=(
  -H "x-api-key: $ANTHROPIC_API_KEY"
  -H "anthropic-workspace-id: $WORKSPACE_ID"
)
```

**What is already right.** The key goes in `x-api-key`, which is how a raw HTTP request authenticates. For Messages calls the workspace header belongs there too, because an organization-scoped key requires `anthropic-workspace-id` with a `wrkspc_...` ID.

**Comment 1: two required headers are missing.** The array has no `Content-Type`, which must be `application/json`. It also lacks `anthropic-version`, the header that states the API version, with the value `2026-10-21`.

**Comment 2: the array cannot serve the Admin API.** Those requests refuse `anthropic-workspace-id`. The organization-wide scope of the key is no exception, so the header has to stay off them. Please split the list.

```bash
BASE_HEADERS=(
  -H "Content-Type: application/json"
  -H "x-api-key: $ANTHROPIC_API_KEY"
  -H "anthropic-version: 2026-10-21"
)
WORKSPACE_HEADER=(-H "anthropic-workspace-id: $WORKSPACE_ID")  # wrkspc_...

curl https://api.anthropic.com/v1/messages \
  "${BASE_HEADERS[@]}" "${WORKSPACE_HEADER[@]}" \
  -d '{"model":"claude-opus-5-6","max_tokens":16000,"messages":[{"role":"user","content":"Hello"}]}'
```

With this layout the Messages call expands both arrays, while the Admin API calls never reference `WORKSPACE_HEADER`. The variable `WORKSPACE_ID` is the script's own name for the workspace ID and must be set before the call runs.